**Q: Just curious, does Claude log it when somebody merely looks at a usage report? And can I tell the Claude Code report apart from the other one?**

Yes to both. The Claude Compliance API's activity feed, `GET /v1/compliance/activities`, records views of each usage report under its own type. `platform_usage_report_claude_code_viewed` means that the Claude Code usage report was viewed, and `platform_usage_report_messages_viewed` means that the messages usage report was viewed.

For Claude Code report views alone:

```http
GET /v1/compliance/activities?activity_types[]=platform_usage_report_claude_code_viewed
```

Add the messages type to `activity_types[]` to get both kinds. Views of the cost report are separate again and appear as `platform_cost_report_viewed`.